**Skipping manual JSON parsing on threads in Go, PHP and Ruby**

Code that uses Claude API message threads (beta) can let the SDK helper turn structured output into a native value. Supply the format while creating the helper, because no later turn can replace it. A Ruby program passes `output_config: {format: MyModel}` to `thread(...)` and reads `reply.parsed_output`. A PHP program names a model class in `outputConfig`, calls `send()` and looks at `parsed` on the text blocks. A Go program calls `Send`, which fills the struct that `Params.OutputConfig.Format.Schema` points to.